**From an interview to this week's issue**

A financial coach recorded a long conversation with a guest and now has the transcript. His beehiiv newsletter is due on Friday, and he wants the issue to sound like his publication.

The Beehiiv plugin in the Claude marketplace includes `draft-post`, which writes a new beehiiv post draft in the publication's own voice. It can start from notes, a transcript, an outline, a link or a topic. It is for when someone wants a new issue, and it also serves a publisher who wants their first post.

The coach adds the plugin to Claude, supplies the transcript and asks for a new issue based on it. What `draft-post` writes is a draft of the post. In a week with no interview, his notes, an outline, a link or just a topic would do as the starting material.